**Recipe: collect Claude's answer and its reasoning into two C# strings**

This recipe uses the Anthropic C# SDK and Claude Opus 5.6. It yields one string for the answer and another for a summary of the model's thinking, the reasoning that comes before the answer.

```csharp
using System.Linq;
using Anthropic;
using Anthropic.Models.Messages;

AnthropicClient client = new();

var parameters = new MessageCreateParams
{
    Model = "claude-opus-5-6",
    MaxTokens = 16000,
    Thinking = new ThinkingConfigAdaptive { Display = Display.Summarized },
    Messages = [new UserMessageParam { Content = "What is the capital of France?" }]
};
var response = await client.Messages.Create(parameters);

var blocks = response.Content.Select(b => b.Value).ToList();
var reasoning = string.Join("\n", blocks.OfType<ThinkingBlock>().Select(t => t.Thinking));
var answer = string.Join("\n", blocks.OfType<TextBlock>().Select(t => t.Text));
```

**Step 1: build the request.** `Model`, `MaxTokens` and a `Messages` list holding one `UserMessageParam` make up the basic single-question call, which `client.Messages.Create` sends.

**Step 2: ask to see the thinking.** Without `Display = Display.Summarized`, the thinking text would be empty. The display default is omitted on Fable 5/5.1/5.2, Mythos 5/5.1/5.2, Opus 4.7+ and Sonnet 5+, a group that includes Claude Opus 5.6. The `ThinkingConfigAdaptive` object is assigned directly: `Thinking` is a `ThinkingConfigParam?`, and an implicit conversion from the variant class does the wrapping.

**Step 3: unwrap.** Every element of `response.Content` is a `ContentBlock` union wrapper. Reading `.Value` exposes the variant object, which is what `OfType<ThinkingBlock>()` and `OfType<TextBlock>()` need to match.

**Step 4: split by type.** When thinking is part of the response, `ThinkingBlock` items come first, and there can be more than one before the `TextBlock`. Selecting by type finds the answer however many of them precede it.